Moving a tool-enabled Claude API request from Claude Haiku 5.5 or Claude Opus 5 to Claude Sonnet 5 adds 68 tokens of fixed overhead. With `tool_choice` at `auto` or `none`, the count goes from 286 to 354; with `any` or `tool`, it goes from 406 to 474. The overhead in question is the tool use system prompt, which the API includes automatically to enable tools. These numbers hold when one or more tools are provided and are added to the request's normal input and output tokens.